**Which refused project deletes in the Claude Compliance API can I fix just by swapping keys?**

For projects in the new projects experience, two 403 responses share that fix: resend with a key that covers only the project's organization.

- With error code `organization_requires_own_api_key` in `error.details.error_code`, send a Compliance Access Key that covers only that organization.
- With no error code and a message beginning `Your API key can delete this kind of`, the key can delete only in its own organization, and that organization doesn't hold the project. This response can also follow an earlier call that already deleted the project.

A third refusal, `organization_compliance_restricted`, is handled differently: don't retry it.